While reviewing a Claude Messages API codebase, you may find an `mcp_servers` entry that ends with a nested object after its `type`, `url`, `name` and `authorization_token` fields:

```json
"tool_configuration": {
  "enabled": true,
  "allowed_tools": ["tool1", "tool2"]
}
```

That nesting calls for a migration to `mcp-client-2025-11-20`. Placing the tool settings within the definition of a Model Context Protocol (MCP) server was the design of a deprecated release of the beta MCP connector, the one selected by the header `mcp-client-2025-04-04`.